**When Claude Code began naming the cause of cloud-session policy failures**

Starting with v2.1.296, a shell command that starts, resumes, or messages a cloud session says what went wrong if the organization policy request fails, in text that opens with `Cloud sessions aren't available:`. Earlier Claude Code releases did not single out the cause. For an unreachable API, an HTTP 403 from a proxy, or unaccepted credentials alike, they printed `Couldn't verify your organization's policy for cloud sessions`.